Logging the request id next to each Claude API reply in C# starts with asking for the HTTP response. Anthropic's C# SDK returns it when `WithRawResponse` follows the client in the call chain. Once the awaited result is in hand, the id is a property on it named `RequestID`, with both letters of `ID` capitalized.

```csharp
AnthropicClient client = new();

using var response = await client.WithRawResponse.Messages.Create(new MessageCreateParams
{
    Model = "claude-opus-5-6",
    MaxTokens = 1024,
    Messages = [new UserMessageParam { Content = "List three prime numbers." }],
});

Message message = await response.Deserialize();
Console.WriteLine($"request {response.RequestID}, message {message.ID}");
```